A contractor is asked to automate the phone lines that several employees at a law office share. Searching for "shared line" turns up two similar names, and he is unsure which one lets him add people and numbers.

The Zoom Phone API has two separate tags, or groups of operations, for shared lines. In the Phone reference of the partner-built Zoom plugin (anthropics/knowledge-work-plugins), the Shared Line Appearance tag holds a single operation, which lists shared line appearances:

```
GET /phone/shared_line_appearances   listSharedLineAppearances
```

The Shared Line Group tag is much larger. It has 16 operations under `/phone/shared_line_groups`, covering the groups themselves, their members, their phone numbers and their policies. Of the two tags, only Shared Line Group has operations for adding members and assigning numbers, such as `addMembersToSharedLineGroup` and `assignPhoneNumbersSLG`.